**Error: `cannot be redeemed from a sandbox with restricted network access`**

```text
fallback_credit_token: cannot be redeemed from a sandbox with restricted network access; retry without it
```

The Claude API sends this 400 `invalid_request_error` when the retry came from code in a sandbox with limited networking. It concerns fallback credit, the beta feature (`fallback-credit-2026-07-01`) in which a token from a refusal lets a retry on another model avoid paying twice to cache the conversation. Remove the token and send the retry again.